# Configuration review: local MCP servers after a move to the Enterprise Admin Console

**Under review.** An administrator's Claude Desktop devices now run on the Enterprise Admin Console's configuration. Their managed profile (the configuration deployed on each device) still sets `forceLoginOrgUUID`, `disableWslSessions`, the network proxy keys, and `isLocalDevMcpEnabled` as `false`. The console's managed MCP servers include a local (stdio) server named `build-tools`. The administrator expects `build-tools` to run and expects users' own local servers to stay blocked.

**Comment 1: the profile is still partly in effect.** It sets keys beyond the app-behavior keys, and `forceLoginOrgUUID` alone would be enough for that. The device therefore keeps taking the network proxy keys, `disableWslSessions`, and any keys that keep a device on its managed profile from the profile. It also honors `isLocalDevMcpEnabled` set to `false`, but only for local (stdio) servers in the console's managed MCP servers.

**Comment 2: `build-tools` won't start as configured.** With that `false` value, Claude Desktop starts a local (stdio) server from the console only if the profile's own `managedMcpServers` lists a local (stdio) server of the same name. Add an entry named `build-tools` there.

**Comment 3: the profile's entry defines the launch.** Once the names match, the app uses the command, arguments, and environment from the profile. Changes to how the server starts belong in the profile's entry.

**Comment 4: users' servers aren't blocked by the profile.** On the console's configuration, the profile's `isLocalDevMcpEnabled` value has no effect on local MCP servers that users add. Turn off **Allow local MCP servers** on the console's **Connectors** page to keep blocking them.